Four XML files hold the comment data that Anthropic's docx skill adds to a Word document: `comments.xml`, `commentsExtended.xml`, `commentsIds.xml` and `commentsExtensible.xml`. The relationships and the content-type overrides get written alongside them, and each comment's ID is auto-assigned. A single script in the anthropics/skills repository handles all of this, and its path within the skill's directory is `scripts/comment.py`.